# True or False: Five Claims About Threshold Compaction

Threshold compaction is a beta feature of Claude Platform. When a conversation's input tokens reach a configured trigger, the API condenses older context into a summary during the request. Test each claim before reading the verdict.

**"Google-managed Google Cloud and Anthropic-hosted Foundry support different models."** False. Claude Models on Google Cloud (Google managed) and Microsoft Foundry (hosted on Anthropic) both offer the feature in beta through the Messages API, for the same 17 models. These are Claude Fable 5.2, 5.1 and 5; Claude Mythos 5.2, 5.1 and 5; Claude Opus 5.6, 5.5, 5, 4.8, 4.7 and 4.6; Claude Sonnet 5.6, 5.5, 5 and 4.6; and Claude Haiku 5.5.

**"Claude Haiku 4.5 is on that shared list."** False. Claude Haiku 5.5 is the only Haiku model on it. Claude Mythos Preview is absent as well.

**"Compaction results are handled statelessly."** True. The server performs the compaction, and its results come back in the API response and are round-tripped through it without state.

**"Zero data retention eligibility comes without conditions."** False. The feature is eligible for zero data retention (ZDR), but restrictions apply to the models designated Covered Models.

**"A feature that qualifies for ZDR must also qualify for HIPAA."** False for this feature. Threshold compaction is not HIPAA eligible, even though it is ZDR eligible subject to the Covered Models restrictions. The endpoint that these two statuses describe is `/v1/messages` when it is called with `context_management`, the request field whose `edits` list holds the `compact_20260112` edit that opts a request in.